A user asked for a policy folder, an existing watchlist or feed URLs while configuring Anthropic's `regulatory-legal` plugin has three options: paste the contents, give a file path, or reply "skip for now." Choosing to skip leaves a flagged gap in the configuration for later completion. Any question that takes more than a quick tap, such as listing regulators, is to be announced as needing a typed answer, and Claude must wait before queuing another. Both behaviors are instructions in the plugin's cold-start-interview skill in the `claude-for-legal` repository.